**I'm writing my first hook callback with the Python Claude Agent SDK. How do I attach it to Bash calls, and what arguments does it get?**

Wrap the callback in a `HookMatcher` and list it under the event name in the `hooks` option of `ClaudeAgentOptions`:

```python
from claude_agent_sdk import ClaudeAgentOptions, HookMatcher

async def audit_bash(input_data, tool_use_id, context):
    return {}  # no decision, normal permissions apply

options = ClaudeAgentOptions(
    hooks={"PreToolUse": [HookMatcher(matcher="Bash", hooks=[audit_bash])]},
)
```

The callback is async and receives three positional arguments. First is `input_data`, a HookInput dict containing `tool_name`, `tool_input` and `hook_event_name`. Second is `tool_use_id`, typed `str | None`, which identifies the tool call being intercepted. Third is `context`, a HookContext reserved for future abort-signal support. With `PreToolUse` and the `"Bash"` matcher, the callback sees each Bash command before it runs.